`output_dtype`, Voyage AI's parameter for the data type of returned embeddings, offers its quantized formats in signed and unsigned pairs:

| Value | What the returned list holds |
| --- | --- |
| `int8` | 1-byte integers from -128 to 127 |
| `uint8` | 1-byte integers from 0 to 255 |
| `binary` | `int8` integers holding bit-packed single-bit values |
| `ubinary` | `uint8` integers holding bit-packed single-bit values |

Not every model necessarily offers every type, because support varies by model.